**Q: I told Claude "we use SAP" and the custom-connector skill came back with more questions. Why isn't that enough to go on?**

Step 1 of the Claude for Manufacturing `custom-connector` skill is to identify the system precisely. It needs the vendor, product, version, deployment model, and who administers the system inside your organization. The skill says outright that "We use SAP" is not enough, because S/4HANA cloud and ECC on-prem are different problems on different tiers of its access ladder, the seven ordered ways it has of reaching a system. For this step the skill also has Claude read `reference/known-systems.md`.